**I sell on Etsy and always seem to miss the holiday rush. Is there anything for Claude that helps with seasonal timing?**

Yes. Seasonal Planner for Etsy is a plugin listed in the Claude marketplace, made for planning seasonal Etsy listings. It addresses three questions a seller faces around a holiday. The first is timing: when to prepare for Christmas, Valentine's Day, Mother's Day, Halloween and other US holidays. The second is fit, meaning which of your existing listings suit a given holiday. The third is tags, specifically which ones to change before the holiday and which to change after it. The holidays it describes covering are US ones. Its marketplace listing has an "Add to Claude" button.